To see how tax settings affect a crypto tax calculation, or to look up capital gains, income or inventory for a given tax year, a user can put the question to an AI assistant linked to their account. Any tax year is covered for those three report types. These requests are among those described on the Claude marketplace for the Summ connector.